**Append or replace? How system events interact with the original prompt**

*Quick one. Managed Agents, `system.message` event. Is it a swap or an addition?*

An addition. When you send a `system.message` event to a Claude Managed Agents session (beta), the server takes the event's content and appends it to the session's system context as a turn with `role: "system"`. The top-level system prompt, which comes from the `system` field on the agent definition, is not replaced.

After the event, the agent has both the original prompt and the appended system turn. There's no need to copy your whole prompt into the event to preserve it, so send only the new guidance. This applies when the agent's primary model supports `system.message`, and the API rejects the event otherwise.